**Troubleshooting: "mismatched tag" while parsing a Claude judge's verdict**

*Symptom.* An evaluation loop that uses a Claude model as a judge logs a line like this one:

```
ERROR:root:XML parsing error: mismatched tag: line 13, column 2
```

*Where it appeared.* That exact message was logged in the recorded end-to-end run of the Claude Cookbook guide "Retrieval augmented generation" (July 2, 2024). The run works through 100 questions. Claude 3 Haiku generated the answers, and Claude 3.5 Sonnet checked each Generated Answer against a reference Correct Answer. A verdict is XML: a `<content>` element holds an `<explanation>` first and an `<is_correct>` value second.

*What the failing verdict contained.* The question was about prompting. Its answers said that XML tags such as `<thinking>` and `<answer>` can be combined with chain of thought reasoning to build structured, high-performance prompts for Claude. Claude 3.5 Sonnet repeated those tag names literally in its explanation and never closed them. In shortened form:

```xml
<content>
<explanation>
1. The use of XML tags (like <thinking> and <answer>) to structure prompts
</explanation>
<is_correct>true</is_correct>
</content>
```

An XML parser takes `<thinking>` and `<answer>` as newly opened elements, so `</explanation>` does not match the element that is still open.

*What to check.* Read the raw verdict before treating the item as a wrong answer. Here the judge had written `<is_correct>true</is_correct>`, so the failure lay in parsing and not in the answer being graded. One workaround in Python reads only the decision, with `verdict_text` holding the judge's reply:

```python
import re

match = re.search(r"<is_correct>(true|false)</is_correct>", verdict_text)
```